**Translating Claude Tag objects into Activity Feed vocabulary**

To find events about a Claude Tag object, first work out what the Activity Feed calls it. Slack channels and Slack workspaces both appear as "agent", as in `ccr_agent_updated`. A Bundle appears as "proxy profile", as in `ccr_agent_proxy_profile_updated`. Two different things appear as "proxy rule", as in `ccr_agent_proxy_rule_created`: a domain entry, and the hosts and paths that receive a Bundle credential. This naming holds for changes from claude.ai and from the Claude Tag API (beta, Claude Enterprise only).